**The GitHub plugin for Claude Code**

The GitHub plugin is an entry in the Claude plugin marketplace that links Claude Code to GitHub. The connection runs through the official GitHub MCP server, the component that sits between Claude Code and GitHub's platform. Through that server, a developer working in Claude Code can interact with GitHub's full API directly.

The practical consequence is that GitHub work can be done in the same place where code is written. Four kinds of GitHub objects can be managed without leaving the development environment: repositories, issues, pull requests and workflows. A developer who notices a bug while working in Claude Code, for example, can create the issue for it from there.

The plugin is also a tool for reading and exploring. It can search repositories, and it lets a user browse code, analyze commits and build an understanding of how a project is structured. The browsing and analysis are not confined to one project. Their scope is every repository that the user has access to, which the marketplace listing describes as "all your accessible repositories."

The Claude marketplace page for the plugin also reports an install count. That listing showed 319,381 installs of the GitHub plugin, and it offered a link for viewing the plugin's code.